**Finding a file that a Clinical Trial Forecast prompt names**

To locate a file named in a prompt, a helper agent in Clinical Trial Forecast, the trial-success forecasting skill in the anthropics/life-sciences repository, starts from the project folder. The step's brief supplies that folder's full path, and the prompt's paths are read as relative to it. One spelling needs adjusting before the lookup: when the path begins with a leading data directory, the helper drops that part and looks for the rest directly in the project folder. That is how the skill treats any path written `data/...`.